**Q: My agent has a stricter tool policy than the default, but it isn't written in my Terraform config. I figure upgrading the Anthropic provider to 0.2.0 leaves it alone?**

A: It may not. After the upgrade, an `anthropic_beta_agent` plans one update if a permission policy differs from the default where the configuration writes none, either in a `default_config` or on a tool listed in `configs`. For `agent_toolset_20260401`, that update loosens the policy to `always_allow`, so read the plan.

To keep a policy, do one of two things before you upgrade. List the `default_config` or `configs` that holds it in `ignore_changes`, or write the policy in the configuration. From 0.2.0 on, a policy has the object form:

```hcl
permission_policy = { always_ask = {} }
```